An engineering manager at a game studio reports the number of security tickets closed each sprint. He suspects the figure says little about whether flaws are actually fixed, or whether new code gets checked before it merges.

In "Seven security projects for defenders to start now," published December 18, 2026, Anthropic's Michael Moore suggests two other measures. For patching, he proposes the median time from disclosure to a verified fix in production. Verification matters because, in his words, "A closed ticket is not evidence that the vulnerability is gone." For security review, he proposes the share of repositories that have both a required agent review and a current threat model. A required agent review means an AI agent's security review is mandatory on every pull request, and Moore recommends keeping the threat model in each repository, updated alongside changes that affect it.